Daniel wrote a cleanup routine that runs when a client says goodbye to his MCP server. It fired reliably until he began testing against the newest protocol revision. Now he disconnects in the MCP Inspector and the server hears nothing at all.

The silence is expected. A modern connection, meaning one on the 2026-07-28 revision of MCP, is sessionless and per-request. No session id exists, so the client SDK sends no HTTP `DELETE`, and disconnecting happens purely on the client's side.

His routine worked earlier because a legacy Streamable HTTP connection (before 2026-07-28) may carry a server-assigned `Mcp-Session-Id`, which the client tears down with a `DELETE`. On a modern connection he cannot hang cleanup on that request. To confirm which era a given test used, he can open **Connection Info** in the Inspector.